An issuer and signing key used by no other deployment are among the prerequisites for workload authorization grants, the beta feature that gets per-agent OAuth tokens in self-hosted Claude Managed Agents. The deployment also needs the latest release on every server and an API client that points at your server. The key is powerful: its holder can sign as any agent, and if it leaks, it works until every authorization server drops it.